**Q: If we take part in the MCP project, are we restricted in what products we can build or sell? And can the policy tell me whether our specific plan is okay?**

You stay free to compete. Nothing in the Model Context Protocol (MCP) Antitrust Policy prohibits or limits a participant's ability to make, sell or use any product, or otherwise to compete in the marketplace. The policy notes that the goal of antitrust laws is to encourage vigorous competition.

On your second question, the MCP Antitrust Policy will not settle it. It offers only general guidance on complying with antitrust law. For a specific question, such as whether a particular plan of yours raises an issue, participants should contact their own legal counsel.